**A months-old session with a huge history**

A property-management company keeps one session alive per building portfolio, and the oldest has handled tenant requests for many thousands of turns. The company is upgrading self-hosted Claude Managed Agents from 0.16.0 to 0.20.0 and can't afford to lose that session.

Size is the danger. When moving from 0.16.0 or earlier, a session holding hundreds of megabytes of events can end permanently unless the server is prepared for it. For a rough estimate, 10,000 turns occupy about 140 MB, so a session of 30,000 turns would be near 420 MB.

Two changes protect it. The operator sets `limits.max_event_read_bytes` to a value larger than the session's event size, and also gives the server more memory. The company estimates its largest session and chooses the limit from that figure.